**Minutes of conversation between a build request and its outcome**

Claude asks for a build, then reads files, calls other tools and answers the user while the build runs. The real outcome shows up much further down the conversation. During that stretch, someone who can plant text has a higher chance of getting it taken for the build's result. This separation comes with async tools on the Claude Messages API, the feature that lets an application answer a slow call as `"running"` and deliver the result later.